A `tool_result` block answers one `tool_use` block in a Claude API tool loop. Its `tool_use_id` is the `id` of the call, and `content` holds the output. All results for a turn travel in one user message. A failed call puts its error text in `content` and sets `"is_error": True`. This Python fragment reports a missing file, where `block` is the `tool_use` block and `path` is the requested path:

```python
tool_results.append(
    {
        "type": "tool_result",
        "tool_use_id": block.id,
        "content": f"File not found: {path}",
        "is_error": True,
    }
)
```